"Same model, three different worlds: Japan, India, Australia" had a half-hour slot on the Code with Claude agenda, from 13:15 to 13:45 on the Builder stage. The session was planned as a bilingual conversation held in Japanese and English, and Anthropic's Head of Community was billed as its moderator. In the same slot, the Founder stage was scheduled to host "The last mile is the spec", presented in Japanese.